**Timeline: Base44's use of Claude, as told in Anthropic's case study**

Base44 is an app builder that turns plain-language descriptions into working applications. Anthropic's case study dates only the growth figures, so the other stages below carry no dates.

**Integration (undated).** Base44 connected Claude via API in just a few hours and immediately slotted it into its multi-model pipeline, the system through which several AI models can serve app generation. User prompts are routed to Claude for initial app scaffolding, UI design and code generation.

**Default model, then a second option (undated).** The team chose Claude Sonnet as its default and said that Claude "performed better for our needs around design reasoning and code logic, which improved the quality and reliability of user-facing features." After that choice, Base44 also gave users access to Opus 4.5 for more sophisticated app creation.

**June to September 2025.** The user base grew sevenfold, and the case study reported more than 1,000 new paying subscribers joining daily.

**June to October 2025.** Over these four months, Base44 captured more than 10% of the AI-powered app builder market, according to the case study.

**At the time of the case study.** Agentic capabilities had already been integrated into Base44.

**Planned.** Base44 intends to develop autonomous app behaviors further as Claude's reasoning capabilities advance. In the team's words, "As Anthropic delivers models with stronger reasoning, bigger context windows, and safer outputs, we'll fold those into Base44."